**First check for a silent agent**

Before rewriting a prompt to make a Claude Fable 5.1 agent talk more, confirm that its notes are being delivered. The model may be reporting findings and next steps between tool calls while the client gets nothing to show. That happens when the Claude API's `thinking.display` setting is left at its default:

```json
"display": "omitted"
```

With that value, the containers for the notes arrive with no content. Those containers are progress-update `thinking` blocks.